**Troubleshooting Agent Skills requests in the Anthropic Go SDK**

These entries cover Agent Skills on the Claude Messages API, called from Go with `client.Messages.New`.

**"My request lists a skill but has no tools."** Skills depend on a code execution tool. Add one:

```go
Tools: []anthropic.ToolUnionParam{
    {OfCodeExecutionTool20260521: &anthropic.CodeExecutionTool20260521Param{}},
},
```

**"I can't find where skills go in the params."** They belong inside `Container`, a union of type `anthropic.MessageCreateParamsContainerUnion`. Use its `OfContainers` variant with a slice of `anthropic.SkillParams`. This loads the latest version of Anthropic's `pptx` skill, suited to a request for a slide presentation:

```go
Container: anthropic.MessageCreateParamsContainerUnion{
    OfContainers: &anthropic.ContainerParams{Skills: []anthropic.SkillParams{
        {Type: anthropic.SkillParamsTypeAnthropic, SkillID: "pptx", Version: anthropic.String("latest")},
    }},
},
```

**"Do I need the beta client?"** No. Both variants of the union, `OfContainers` and `OfString`, are non-beta.

**"I passed the container id through `OfString` on my skills follow-up."** That variant is for returning an id when no skills are in use, for example on a `pause_turn` continuation or to keep files across requests. With skills, set `ID` on `OfContainers` next to the same `Skills`.

**"`Files.Download` didn't give me bytes."** It returns an `*http.Response`. Take the `FileID` from a code execution result's `b.Content.Content` as `id`, then stream the body into a local file and close both:

```go
file, err := client.Files.Download(ctx, id, anthropic.FileDownloadParams{})
if err != nil {
    log.Fatal(err)
}
out, err := os.Create(id)
if err != nil {
    log.Fatal(err)
}
if _, err := io.Copy(out, file.Body); err != nil {
    log.Fatal(err)
}
file.Body.Close()
if err := out.Close(); err != nil {
    log.Fatal(err)
}
```